**I'd like to preload a new session with about 80 user messages plus one system note. Doable at creation?**

That plan breaks two rules. A Claude Managed Agents session's `initial_events` array, which carries events in the create request, holds at most 50 entries, so 80 is too many. It also accepts only two event types, `user.message` and `user.define_outcome`, which rules out a `system.message`.

People trip on that second point because a scheduled deployment has its own `initial_events`, and that one does take `system.message`. A session's list does not. Trim the list to 50 or fewer events of the two permitted types, because validation is all-or-nothing and one rejected event means no session gets created.